**Will Claude notice a change to our authorization server's metadata sooner if I ask an Owner to clear something in claude.ai? The connector goes through a Claude Enterprise MCP tunnel.**

An Owner can't speed it up. Claude keeps a saved copy of the OAuth metadata, and you can't clear that copy. Your edit takes effect when Claude reads the metadata again, which happens at a sign-in, so waiting is the remedy.

One group of values sits outside this delay. If the connector has a Tunnel OAuth configuration, the issuer and endpoints entered there aren't affected by the saved copy. Check where the value that you changed lives: a field in a metadata document waits for the next read, while the issuer and endpoints in the Tunnel OAuth configuration don't depend on it.